# How far to trust a project's spend figure

A claude.ai project can carry a project tag, a label made of a key such as `cost_code` and a value such as `CC-4410`. The Usage and Cost Analytics API can group usage and cost by project, by project tag, or by both. This grouping is in beta, and it is offered only to Claude Enterprise organizations that have access to project tags. Anyone who bills departments from the resulting numbers should understand three properties of how cost gets attributed.

**People supply the attribution.** A member decides which project a piece of work goes into, and people also choose the tags on each project. Claude does not check whether the work belongs to that project or that tag, so a row labeled `CC-4410` shows where users filed their work.

**The moment of use fixes the value.** Usage is credited to whatever value the project had at the time the usage occurred. Adding, editing or removing a tag afterward leaves earlier usage where it was. A project that ran untagged for a week keeps that week under a `null` value, which is why the tag should be set before work begins. Only the project's own tags count, so a tag on a chat or session outside a project gives that usage no value in these reports.

**Some cost never reaches a project.** A `null` project ID marks usage with no project. Examples of cost listed this way include part of each claude.ai Research run's cost and most usage from before reporting by project became available to the organization. A chargeback policy needs a plan for that remainder, because it has no project to bill.